**Q: How much of Anthropic's published IP list can I rely on with Claude Platform on AWS?**

Only part of it. Your API requests skip Anthropic's inbound addresses and go to this endpoint, where `{region}` is your workspace's AWS region:

```text
aws-external-anthropic.{region}.api.aws
```

That hostname resolves to AWS IP address ranges, so allowing `160.79.104.0/23`, `153.61.224.0/22` or `2607:6bc0::/48` does nothing for those requests.

For traffic heading toward your systems, Anthropic's fixed outbound ranges (`160.79.104.0/21` and `153.61.208.0/20`) don't account for everything. On Claude Platform on AWS, OpenTelemetry trace deliveries come from other addresses, and some calls come from unlisted addresses. Both can change, so an allowlist holding only the two fixed ranges won't match all of this traffic.